# Lab: a cooking assistant on a message thread in TypeScript

**Goal.** Run a two-turn chat with Claude Opus 5.6 over a message thread, the beta Messages API feature that keeps a conversation on the server for a short time. You need `@anthropic-ai/sdk` 1.2.0 or later.

```typescript
import Anthropic from "@anthropic-ai/sdk";

const client = new Anthropic();

const thread = client.beta.messages.thread({
  model: "claude-opus-5-6",
  max_tokens: 16000,
  cache_control: { type: "ephemeral" },
  system: "You are a cooking assistant. Give quantities in grams.",
  unsupportedRequestBehavior: "continue_unthreaded",
});

await thread.send({ role: "user", content: "I want to bake rye bread." });
const reply = await thread.send({ role: "user", content: "How much water do I need?" });
```

**Observe the awaits.** Building the helper is written without `await`, while each `thread.send` has one. The resolved `reply` is the usual message object.

**Observe where settings live.** The model, token limit, system prompt and caching choice appear once, at creation. A turn contains just its message. On continue requests (every turn after the first), the helper omits `system` and `tools` for you.

**Consider the caching line.** It is optional, and including it caches each turn. A thread does no caching on its own. Decide at the start, because top-level `cache_control` is a fixed field whose value has to be identical on all requests of the thread.

**Consider the fallback line.** Should the API refuse threads, which can happen for an organization with HIPAA readiness enabled, `"continue_unthreaded"` makes the helper send without `thread`. The Python SDK names the same option `unsupported_request_behavior`.

**Check yourself.** Can the second turn switch top-level caching off? It cannot. The API would return a 400 `thread_fingerprint_mismatch`.